A university's desktop administrator plans to pause the interactive pages that staff build with Claude for one semester, and she assumes that everything will be waiting afterward.

In Claude Desktop on 3P (third-party mode), those pages are live artifacts, and the pause is done by setting `liveArtifactsEnabled` (boolean, since version 18.57950.0) to `false`. The change itself deletes none of them. They no longer open, so they cannot use connectors or ask Claude, and staff see at most a saved preview of each page.

Her assumption can still fail if the university also sets `chatSessionRetentionDays`. Viewing the saved preview does not count as use, so that key can still delete live artifacts made in chats, even ones whose previews people keep looking at. She should review `chatSessionRetentionDays` before starting the pause.